**Worked example: a gas and fee rollup in TRES Finance**

Suppose a candidate rollup rule in TRES Finance is meant to collect both gas and fee sub-transactions, and it sets `fees: ONLY` together with `subtxType: GAS`. The tres-rollup-review skill, from the TRES Finance plugin for Claude Code, names this as a gotcha. `fees: ONLY` already keeps GAS and FEE, so `subtxType: GAS` is redundant, and it also narrows the rule to GAS and drops FEE. A gas/fee rollup needs `fees: ONLY` alone. The other settings are `EXCLUDE`, which drops GAS/FEE, and `INCLUDE`, which keeps everything.

The same types can be expressed as `subTransaction` filters, where casing flips. The rule's `subtxType` enum is UPPERCASE, but `type` and `type_In` take the lowercase FinancialAction value. The rough equivalent of `fees: ONLY` is:

```graphql
type_In: ["gas", "fee"]
```

A single `subtx_type` can be counted exactly with `type: "<value>"`, for instance `type: "gas"`.

In Mode A, the skill's pre-create gate, each candidate gets one verdict. FIX covers a config problem and states the exact change. DROP applies to a rule matching 0 sub-transactions, which must not be created. PASS means ready to propose and carries the exact sub-transaction and parent-transaction count. An overlap would be only a note.

Once a rule exists, its output is inspected with:

```graphql
type_In: ["rollup","rollup_fee"], typeId: "<rule_id>"
```

`typeId` must never be used alone, since on other types it means something else entirely. For on-chain evidence, the hash is `tx.identifier`, selected as `tx { identifier }`.